`agent-memory-2026-07-22` is the `anthropic-beta` value in Anthropic's example requests for retrieving a memory store, the named container for agent memories in Claude Managed Agents. The examples for the Claude API, Claude Platform on AWS and Google Cloud (Anthropic managed) all send it, paired with `anthropic-version: 2026-10-21`.

```
anthropic-version: 2026-10-21
anthropic-beta: agent-memory-2026-07-22
```